**Writing the IAM setup for a Managed Agents worker on Claude Platform on AWS. Full list of what the principal needs?**

For a Claude Managed Agents self-hosted environment worker (beta), the IAM principal that the worker runs as needs three things, delivered through two policies:

1. The `AnthropicSelfHostedEnvironmentAccess` managed policy, attached to the principal.
2. The `sts:GetWebIdentityToken` action.
3. The `sts:TagGetWebIdentityToken` action.

Items 2 and 3 are AWS Security Token Service (AWS STS) actions, and you grant both in a policy of your own. Attaching the managed policy is therefore only part of the setup. Review the principal for the second policy as well, and confirm that it includes both STS actions rather than just one of them.